A control can go from `passed` with a `null` `attestation` to showing its attestation, while your store holds an `accepted_risk` activity for it the whole time. In the Compliance API's daily Security posture check, the earlier state put a row 9 placeholder (a stand-in record) on the control, and the attestation's appearance resolves it. A single review is due when the risk has come into effect, which the response reports with the status `failed_check_accepted_risk`.